An advisor response, the plan or course correction returned through the Claude API's beta advisor tool, typically contains 400 to 700 text tokens. With thinking counted, the total is typically 1,400 to 1,800 tokens. Those tokens are billed at the advisor model's rates, but they are only guidance. The full final output is generated by the executor model, which is the faster, lower-cost model that requested the advice. Keeping that larger job at the executor's lower rate is where the savings come from.